**When a Claude connector developer needs a test account**

Whether a developer must supply test access for a Claude connector depends on the kind of directory listing and on whether the connector requires sign-in. No test account is needed for a Community listing. A reviewer's email asking for access comes when the connector needs sign-in and goes through a review in which someone tests it hands-on. That process is Verified review in the Claude connectors directory.